The `credentials` argument of `AnthropicGoogleCloud`, the Anthropic Python SDK client for Claude on Google Cloud, accepts explicit service-account credentials. They are built with `from_service_account_file` from `google.oauth2.service_account`, using the `cloud-platform` scope. The `project` argument can be left out, because the client takes it from the service account when omitted:

```python
from google.oauth2 import service_account
from anthropic import AnthropicGoogleCloud

credentials = service_account.Credentials.from_service_account_file(
    "service-account.json",
    scopes=["https://www.googleapis.com/auth/cloud-platform"],
)

client = AnthropicGoogleCloud(
    location="us-central1",
    workspace_id="wrkspc_...",
    credentials=credentials,
)
```